**I assumed automating an upload meant clicking through the OS file picker. How does Claude's browser use tool do it, and what do I need in place first?**

It skips the picker. The optional `file_upload` member of `browser_toolset_20260801` sets files straight onto an `<input type="file">` element, which is more reliable than driving a native chooser. The element is identified by reference only, for example `{"type": "ref", "ref": "ref_12"}`.

The member is disabled by default, and the prerequisite is path control. Claude composes file paths while reading untrusted pages, so enable it only if your executor resolves every path, following symlinks and `..` segments, and rejects whatever falls outside a dedicated, allowlisted upload directory. That directory should contain the task's files and nothing else.